A brief on today's visitors, research into a visiting company, contacts worth reaching, or a personalised outreach draft can each be requested by describing the need, and Claude selects the matching skill. This is how the Leadfeeder plugin on the Claude marketplace works once it is set up. Setup means installing the plugin and signing in with the user's own Leadfeeder account.